On Monday, the Primary Owner at an advertising agency added the company's AWS KMS key to Claude Enterprise. By Tuesday two questions have reached the internal-tools developer: does the key cover last month's work, and why does a feature behave differently today?

Both answers come from how customer-managed encryption keys (CMEK), keys you hold in your own cloud account, work on Claude Enterprise. The key protects data written from the time it is added onward, so last month's work falls before that point. Adding it also turns off or changes some features for every user, because CMEK applies to the whole organization.

The remaining task is to tell users which features changed. Rolling back isn't possible: the key can't be removed or replaced, and if it is deleted, Anthropic can't recover the data it protects.